Anthropic's AcmeBot enterprise chatbot example, which shows how to keep Claude in character, divides its prompt between two places. The system prompt holds the role. The user turn opens with the end user's query wrapped in XML tags, where `{{USER_QUERY}}` is a placeholder for the query text:

```text
Here is the user query for you to respond to:
<user_query>
{{USER_QUERY}}
</user_query>
```

After the query, the same user turn lists rules for interaction and then guidelines for handling particular scenarios.